**Keep Claude Code's bash commands in one directory**

*Is there a way to pin the directory that bash commands run in? I vaguely recall the same release changing something about streaming input too.*

The tool for that is an environment variable, `CLAUDE_BASH_MAINTAIN_PROJECT_WORKING_DIR`. Claude Code 1.0.18, released June 9, 2025, added it to freeze the working directory for bash commands.

You remember the second change correctly. Version 1.0.18 also added streaming input support without requiring the `-p` flag, the short form of `--print`. Both features are tied to that June 9, 2025 release, so run `claude --version` if you need to confirm that your installation is 1.0.18 or newer.